# Worked Example: Turning a Sublease PDF into Text for Claude

The Claude Cookbook guide "Summarization with Claude" (Alexander Bricken, August 7, 2024) concentrates on legal documents, the kind of long, tiring reading that is dense with fine print and legal terminology. Its sample is a publicly available Sublease Agreement taken from the sec.gov website. This example follows that file through data preparation in Python.

Preparation happens before any summarizing and has three stages: extract the text from the PDF, clean it, and make it ready for input to the model. The first stage relies on the `pypdf` package:

```python
import pypdf

pdf_path = "data/Sample Sublease Agreement.pdf"

def extract_text_from_pdf(pdf_path):
    with open(pdf_path, "rb") as file:
        reader = pypdf.PdfReader(file)
        text = ""
        for page in reader.pages:
            text += page.extract_text() + "\n"
    return text
```

The `"rb"` argument opens the file in binary mode. `pypdf.PdfReader(file)` builds a reader, and the loop walks through `reader.pages`, adding each page's extracted text plus a newline to a single string. What comes back is the whole agreement as one piece of text, which then goes on to cleaning and final preparation.

Two variations cover other inputs. To try a PDF of your own, import it into the directory and point `pdf_path` at the new file; the function itself stays the same. If the material is already plain text that you can copy and paste, the PDF step is unnecessary: skip it and define `text = <text blob>` directly, with your pasted content in place of the placeholder.